`AnthropicOkHttpClient.builder()` is where an Anthropic Java SDK client gets tied to a cloud platform. Its `.backend()` method takes the platform's `Backend` implementation, for example `VertexBackend`, `BedrockBackend`, `FoundryBackend` or the beta `AwsBackend`. Each of those classes comes from a platform artifact that is installed next to `anthropic-java`. The base dependency stays in the build, since it provides `AnthropicOkHttpClient`.

```java
AnthropicClient client = AnthropicOkHttpClient.builder()
    .backend(BedrockBackend.fromEnv())
    .build();
```